Claude Opus 5, Claude Haiku 5.5 and Claude Sonnet 5.5 can each turn off thinking on the Messages API, but only at `high` effort or lower. The `thinking.type` value is not the same for all three. Opus 5 and Haiku 5.5 take `disabled`, while Sonnet 5.5 takes `between_tools`. These pairings and the effort condition are identical on the Claude API, Amazon Bedrock, Claude Platform on AWS, Google Cloud and Microsoft Foundry.